**Q: How do we turn a finished life sciences AI pilot into funding for more, per Anthropic's roadmap?**

Days 61–90, the "Scale" phase of the 90-day roadmap in Anthropic's Enterprise AI Transformation Guide for Life Sciences, convert pilot results into an expansion mandate. The team runs a post-mortem, a review of the pilot that looks past the headline numbers to workarounds, surprises and adoption patterns. It then takes results to the steering committee convened in the first month, presents metrics against the baselines set in month one, and secures budget and sponsorship for the next wave.